**Q: I mostly work in R. Once nf-core/atacseq has given me peaks, how do I load them and annotate them?**

The bio-research plugin's reference for nf-core/atacseq 2.1.2 does this downstream step with two R libraries, `ChIPseeker` and `GenomicRanges`:

```r
library(ChIPseeker)
library(GenomicRanges)
peaks <- import("consensus_peaks.bed")
peakAnno <- annotatePeak(peaks, TxDb = TxDb.Hsapiens.UCSC.hg38.knownGene)
```

The input, `consensus_peaks.bed`, is the pipeline's file of peaks merged across replicates, found in `macs2/narrowPeak/consensus/` within the results folder. `import` reads it into `peaks`. Then `annotatePeak` annotates those peaks, with `TxDb.Hsapiens.UCSC.hg38.knownGene` passed as the `TxDb` argument, and the result is stored in `peakAnno`.